**Asking a code-review agent to start work from a shell script**

Once an agent and a session exist in the Claude Managed Agents beta (header `anthropic-beta: managed-agents-2026-04-01`), a script without an SDK can hand the agent an instruction such as "Review the auth module for security issues". That sentence becomes the `text` of a text block, the block goes in `content`, and the whole object is wrapped in `events`:

```json
{"events": [{"type": "user.message", "content": [{"type": "text", "text": "Review the auth module for security issues"}]}]}
```

The script sends this body with `POST https://api.anthropic.com/v1/sessions/$SESSION_ID/events`. The type that marks the object as user input is `user.message`.